**Q: My understanding is that the history file in an ip-legal matter workspace only ever gets added to, with the latest event first. Is that right?**

Yes. The matter-workspace skill in the ip-legal plugin (Anthropic's claude-for-legal repository) defines each matter's `history.md` as an append-only event log with the most recent entry at the top. A new matter's log is seeded with one dated entry:

```markdown
# History: [Client] — [short description]

Append-only event log. Most recent at top.

---

## [YYYY-MM-DD] — Matter opened

Intake completed. Slug: `[slug]`. Status: active.
```

That opening entry notes that intake was completed, the matter's slug and its active status. It can also carry any initial context worth preserving beyond matter.md; the template's example is "Opened in response to watch-service hit on `APEXLEAF` in class 25."